**How a message thread's contents are held**

A message thread, created by a `/v1/messages` request with `thread` (beta on Claude Platform), contains the conversation, the system prompt, and the tools. The API holds these contents in memory and encrypts them under a server-managed key. It never writes them to durable storage. Keeping them on the server is what allows later turns to send only new messages. Threads are still not eligible for zero data retention.